Staying authentic while using AI to think about a career or look for a job is one concern a student may have. Another is learning with AI in a way that adds to their talent, effort and education without replacing them. A student may also want an AI policy of their own, grounded in their individual values. Claude Academy's AI Fluency for Students course provides all three, alongside the 4Ds, its framework for effective, efficient, ethical and safe AI interactions.